**What counts as an "exhausted" error in Managed Agents, and how do I detect one in Go?**

It is a `session.error` event whose retry status has the type `exhausted`. The field is `retry_status` in the API, and in Go you read it as `RetryStatus`. C# uses `RetryStatus` too, while Java and PHP use `retryStatus`.

In a Claude Managed Agents session with async tools (beta), don't handle all of these errors alike. Some are stops, and after most stops the agent's scripts stay open. Others aren't stops: they end the scripts, and the server closes the scripts' calls. An example is an `exhausted` error that occurs because the thread isn't allowed to run or to use its model.